`verification_uri` and `verification_uri_complete` are the two addresses Zoom returns with a device code in its device flow, the authorization path for devices without browsers. According to the zoom-oauth skill in the partner-built Zoom plugin (anthropics/knowledge-work-plugins), an app can direct the user to `verification_uri` and display the `user_code` for manual entry, or it can use `verification_uri_complete`, where the code is prefilled. The user then signs in and allows the app.